**Threshold and baseline flags in MCP Inspector load testing**

The threshold flags of MCP Inspector load testing judge the result of a run. There are five: `--load-max-error-rate`, `--load-max-p50`, `--load-max-p95`, `--load-max-p99` and `--load-min-throughput`. A second group, `--load-baseline` and `--load-max-regression`, compares the run against a baseline. Every one of these flags requires `--load`, which load-tests a tool instead of calling it once.